Binder Gauntlet, Anthropic's Claude Code skill for designing and checking miniprotein binders, has two practical requirements beyond the user's expertise. The first is GPU compute that the user controls. One GPU machine is enough for the first run, and a Kubernetes namespace or a Slurm partition with GPUs serves to scale out. The second is a person who can install the open-source structure-prediction and design tools, either on the machine or in a container image.